Custom logic is one of two reasons to write a refusal retry by hand on Claude Platform. A refusal retry takes a request that came back with `stop_reason: "refusal"` and sends it to a different Claude model. When an application needs its own rules around that step, it performs the retry in its own code and does not lean on server-side fallback. The second reason is a model with no server-side fallback at all, such as Claude Haiku 5.5.